**Why `dataclasses.replace` instead of flipping the flag in place?**

*Honestly curious. I'd have written `tokens.on_hold = True` and moved on. Does the copy in Anthropic's Python Linked billing refresher do anything?*

The copy keeps an unheld version around. Before any network call, the refresh sample (Claude Platform OAuth, beta) writes a held record to your secret store:

```python
held = replace(tokens, on_hold=True, hold_reason="lost")
save_tokens(connection_id, held)
```

A hold marks the customer's refresh token as possibly used. Since it is saved first, a process that stops mid-refresh leaves the hold in the store, and a restart can't send the token a second time.

`replace` returns a new object, so `tokens` is unchanged. When the sample learns that the token is still safe, for example because the first request never connected, lifting the hold takes one line:

```python
save_tokens(connection_id, tokens)
```